# Briefing: how the earnings-reviewer plugin guards against the wrong quarter

**What it is.** The earnings-reviewer agent plugin in Anthropic's GitHub repository anthropics/financial-services has an earnings-analysis skill. Its reference file workflow.md, "Detailed Workflow for Earnings Updates," sets out step-by-step instructions for every phase of producing an earnings update.

**Where the guard sits.** The first phase, Earnings Data Collection, is estimated to take 30-60 minutes. Its opening step identifies the latest earnings period. Claude is told to search for the newest release, understand the company's fiscal calendar, pass a mandatory verification and handle differences in how quarters are named.

**Mistakes the file lists.** Five errors are named for Claude to avoid. One is using earnings data from training without searching. Another is assuming, from expectations, that a quarter such as "Q3 2024" is the latest. The remaining three concern dates: grabbing the first release found without checking its date, failing to compare the release date with today's date, and proceeding when the release is 4+ months old.

**Signals that force a restart.** The verification stage names red flags, and any one of them means the wrong quarter was obtained. They include a release date more than 90 days old, reliance on expectations instead of what searching found, and the use of training data without a search. Not having seen a press release or filing that confirms the quarter exists is also a flag, as is being unable to state the exact release date. When any flag is present, the instruction to Claude is to stop, search again and not proceed with outdated data.